ActVox is a plugin listed in the Claude marketplace. It lets a user read and update a shared ActVox workspace from Claude. The workspace content it covers is pages, tables, comments, files and assigned tasks. Access follows the permissions that the user grants when signing in, so those permissions set what Claude can reach and change through the ActVox plugin.